# Decision tree: ending an admin session in the `ant` CLI

You have finished work on the Claude Admin API with an `org:admin` OAuth token, obtained through an `ant` profile named `admin` and exported to `ANTHROPIC_AUTH_TOKEN`. Always begin by dropping the token from the shell:

```bash
unset ANTHROPIC_AUTH_TOKEN
```

**Question 1: which profile carried the `*` in `ant profile list` before you logged in?** The asterisk marks the active profile, which is why the list is checked ahead of the login.

- *An ordinary profile, for example `work`.* Return to it with `ant profile activate work`.
- *None, or `admin` itself.* Go to question 2.

**Question 2: does any profile other than `admin` exist?**

- *Yes.* Activate one of those profiles with `ant profile activate`.
- *No.* Log out completely:

```bash
env -u ANTHROPIC_BASE_URL ant auth logout --all
```

This command is not limited to `admin`. It removes every profile and every credential, so it belongs only on the branch where no other profile is available.

**Question 3: did `ANTHROPIC_BASE_URL` have a value before the session?** The setup unsets that variable before exporting the token, since a proxy or gateway named in it would otherwise be handed the admin token.

- *Yes.* Set it again now, or close the shell. Until one of those happens, calls from this shell do not pass through the proxy or gateway.
- *No.* There is nothing to restore.

Answer question 3 last, once the token is unset and the profile has been dealt with.